The steps of Enterprise Frontier Safeguards (EFS, beta) setup on Claude Platform on AWS can be ranked by how far each can be undone:

* **Attaching a customer-managed key:** permanent, with no undo.
* **Getting access for the organization:** not removable by the organization alone; removal means contacting the Anthropic account team.
* **Using customer-owned storage:** partly reversible. The bucket can be changed, or its use stopped, but stopping takes the workspace off EFS.